**`$(go env GOPATH)/bin` and the `ant` binary**

`$(go env GOPATH)/bin` is the directory where `go install` puts `ant`, the command-line tool for the Claude API, when it is installed from source with Go 1.26.11 or later. If your `PATH` already includes this directory, nothing needs to change. Otherwise, append it:

```bash
export PATH="$PATH:$(go env GOPATH)/bin"
```